**Q: Upgrading from Claude Sonnet 5 to Sonnet 5.6 soon. Will anything on the price list go up?**

No rate rises, and one falls by half. Claude Sonnet 5.6, Claude Sonnet 5.5 and Claude Sonnet 5 all charge $2 / MTok (million tokens) for base input, $2.50 / MTok for 5-minute cache writes, $4 / MTok for 1-hour cache writes and $10 / MTok for output.

Cache hits and refreshes, meaning reads of a prompt prefix from the prompt cache, are where they differ. Claude Sonnet 5 charges $0.20 / MTok, and Claude Sonnet 5.6 and Claude Sonnet 5.5 charge $0.10 / MTok. Reading 50 million cached tokens therefore costs $10 on Claude Sonnet 5 and $5 on either newer model.